The value of `OTEL_LOG_RAW_API_BODIES` decides how Claude Code delivers raw Anthropic Messages API bodies in its OpenTelemetry export. With `=1`, it emits `api_request_body` and `api_response_body` log events whose `body` attribute holds the JSON-serialized payload, truncated at the content limit (60 KB by default). With `=file:<dir>`, it writes untruncated bodies to `.request.json` and `.response.json` files under that directory, and the events carry a `body_ref` path in place of the inline body. Ship that directory with a log collector or sidecar rather than through the telemetry stream.